Grace runs a ceramics studio, and one regular buyer appears as "Robert Lin" in her books and "Bob Lin" in her online shop. She asks how anything can tell that his recent payment belongs to the invoice in her ledger.

For its recent-payment check, the invoice-chase skill in Anthropic's Small Business plugin matches on email where both the ledger and the processor or storefront expose one. The same person's name form routinely differs between those records, while the email is the stable key. Without an email on both sides, it matches by name and marks the row "name match only — verify" in the table.

Airwallex works differently. The check is the invoice's own `payment_status`, read in one list call with no date window. An invoice reading `PAID` while the ledger still carries the balance is "possibly paid — verify."